**What a Claude skill is**

A skill, as Anthropic's "Complete Guide to Building Skills for Claude" defines it, is a folder. One file inside it is required: `SKILL.md`, which holds the skill's instructions written in Markdown with YAML frontmatter. Three subfolders may accompany that file, and all three are optional: `scripts/`, `references/` and `assets/`. A folder with only `SKILL.md` therefore has everything the guide marks as required.